**With that much AI-written code, Deepgram must let agents push to production on their own, no?**

No. Every production change at Deepgram carries human sign-off, and every deliverable has one responsible human, even though the speech-model company rebuilt its engineering on Claude.

Kris Efland, Deepgram's VP of Engineering, distinguishes between getting code to run and getting it right. "Getting 'water through pipes' is easy now," he said in Anthropic's case study. "Getting all the bugs out still requires reading the code." So a person at Deepgram remains accountable for each deliverable and approves each change before it reaches production.